**For Zoom Client View, I just send the meeting number, a name and `password` to join, right?**

Not quite: one parameter is missing and one is misspelled. `ZoomMtg.join()` in the Zoom Meeting SDK Web Client View requires four parameters. `signature` is an SDK JWT that comes from your backend, and from v5.0 onward it must include the appKey prefix. `meetingNumber` is the meeting or webinar number, given as a string or a number. `userName` is the display name. The meeting password goes in `passWord`, spelled with a capital W.

```javascript
ZoomMtg.join({
  signature: signature,
  meetingNumber: meetingNumber,
  userName: userName,
  passWord: passWord
});
```